**Q: I printed the variables in my Claude Code cloud session and `AWS_ACCESS_KEY_ID` equals `proxy-injected`. I never set that. Is it a working key?**

It isn't a real credential. When an AWS or Google Cloud variable such as `AWS_ACCESS_KEY_ID` has the value `proxy-injected` in a Claude Code cloud session, the session itself put it there as a placeholder. That explains why you see a value you never entered.

For real AWS or Google Cloud credentials, add network secrets. You store them in the cloud environment that the session runs in, the same environment where you configure network access, environment variables and the setup script.